Penalties of $10K–$200K per violation, a 60-day cure period and enforcement held exclusively by the state Attorney General are the terms that Anthropic's AI Governance Currency Watch gives for a Texas AI law in force since January 1, 2026. The watch list, `references/currency-watch.md` in the `ai-governance-legal` plugin of anthropics/claude-for-legal, states this status as of May 2026 and advises verifying such figures before relying on them. The Texas law is TRAIGA.